**`readOnlyHint` and `read_only_hint`: setting hints on `ToolAnnotations`**

`ToolAnnotations`, the Python Agent SDK class for a tool's behavioral hints, gives each hint both a camelCase and a snake_case spelling. When setting a hint, either spelling works and the result is the same. The snake_case names require Python Agent SDK 0.2.140 or later. This freedom applies to setting; reading a hint back has to match the installed `mcp` version.

```python
from claude_agent_sdk import ToolAnnotations

a = ToolAnnotations(readOnlyHint=True)
b = ToolAnnotations(read_only_hint=True)  # equivalent to a
```